Imagine a revenue lookup tool whose output Claude's script fails to interpret. Because Claude deserializes tool results in code, two questions locate the cause. Does the tool hand back string data that can be deserialized? And does its description state the output format, including the JSON structure and field types? Fixing these addresses the "tool result not parsed correctly" problem in programmatic tool calling, the Claude API feature that needs code execution tool version `code_execution_20260120` or later.